An organization that wants to govern its Claude usage with a security or compliance platform it already runs can check for its vendor among those that Anthropic names. Zscaler, Wiz, Splunk, SentinelOne, Proofpoint, Palo Alto Networks, Okta and Netskope appear there, as do Microsoft Purview, IBM Guardium, Fortinet, Datadog, CrowdStrike, Cloudflare and Check Point. Each of these providers has an integration powered by the Claude Compliance API.